**A JSON error from a company gateway and the Code tab's saved sign-in**

A company proxy or gateway that replied with a JSON error to a background sign-in renewal could make the Code tab in Claude Desktop drop its saved sign-in. When a local, WSL, or SSH session needs a new saved sign-in and there's no recent sign-in, the app shows the `Sign in again to continue` card. The proxy-related loss applied to releases before Claude Desktop v5.11492.0.